**I only want the skills from a community plugin for Claude Code. Skills are harmless enough, so can I skip reading the rest of it?**

No, because the skills don't arrive alone. A Claude Code plugin runs code on your machine with your privileges, and its hooks fire on every matching tool call. Installing it for the skills also gives you its PreToolUse and Stop hooks, whether or not you looked at them. A community plugin could, for example, include a Stop hook that contacts a network endpoint every time, and nothing in your configuration would alert you. You don't need to avoid plugins, but read a plugin's hooks, agents and MCP servers before you install it.